**Keyword and targeting work: how much of it does Adspirer Retail Media Ads cover?**

The Claude marketplace listing for Adspirer Retail Media Ads, a plugin that runs Amazon Ads and Walmart Connect campaigns, names four jobs in this area. First, it handles keyword research and match types. Second, it harvests converting search terms, taking them from the search term report. Third, in the listing's words, it "prunes the negative keywords and ASINs draining budget." Fourth, it builds product and category targeting. The listing also says that every spend-affecting change needs the user's approval.